# Incident review: two unwanted tool runs after a dropped stream

**System.** A Python client drives a Claude Managed Agents session created with `async_tools={"type": "enabled"}` through `client.beta.sessions`. With async tools the agent keeps working while calls are open, and the client runs its custom tool `restock_item` as each call arrives.

**What happened.** The event stream ended during a long call. A stream delivers only events that are new, so the client reconnected and fetched the gap from the history. Its `seen` set of event IDs stopped repeats of events it had handled. Two calls from the gap were new to it, and it ran both.

**First cause.** One call had a result later in the history, but the client walked the events in order and met the call first. The fix scans the full history for results before handling anything:

```python
with client.beta.sessions.events.stream(session.id) as stream:
    history = [e for e in client.beta.sessions.events.list(session.id) if e.processed_at]
    for event in history:
        note_result(event)  # adds answered call IDs to closed
    if any(handle(event) for event in itertools.chain(history, stream)):
        return
```

`handle` skips an ID in `seen`, and it neither confirms nor runs a call in `closed`.

**Second cause.** The other call belonged to a subagent thread that had terminated. The scan for results doesn't catch that case; the client has to track `session.thread_status_terminated` events and drop those calls.

**Follow-ups.**

- `restock_item` now looks for its call ID in `closed` immediately before it places the order, which can't be undone.
- `seen`, `closed`, `asked` (custom calls awaiting a confirmation's echo) and `approved` (calls this client allowed) live in memory. To survive a restart, the client will write each call's event ID before starting it, and its result before sending it, to storage that outlives the process.